**Spotting the key that currently signs Access Transparency checkpoints**

To tell which key of a given algorithm signs new checkpoints for an Access Transparency transparency log (beta, served by Anthropic's Compliance API), look at list position. The current signer leads its algorithm's group, and the other keys of that algorithm trail it from newest to oldest. The groups are ordered too: ECDSA precedes other algorithms such as `ml_dsa_65`. At least one key is always present. This ordered list is the `log_keys` array in the response of `GET /v1/compliance/transparency_log/keys`.